Lena, a technical writer, has a sticky note with a plugin's name on it and no record of where the plugin comes from. Installing it by name alone in Claude Code returned `Plugin "<name>" not found in any marketplace`, and she was advised to add the marketplace's name, which she doesn't know.

A marketplace is a catalog that Claude Code installs plugins from, and two views in a session help her work out the right one. First she lists the marketplaces she has:

```text
/plugin marketplace list
```

Next she types `/plugin` to open the interactive panel and browses **Discover** for the plugin name. With both names in hand, she installs with the full form, which makes Claude Code refresh that marketplace before the lookup:

```text
/plugin install <name>@<marketplace>
```